A contractor joining a fitness-app team gets a one-line ticket: find out whether the workout-planning agents on Google Kubernetes Engine (GKE) still depend on the older sandbox API.

For self-hosted Claude Managed Agents, two checks answer it. GKE's automatic upgrades replace the Agent Sandbox add-on's `v1alpha1` API with `v1beta1`, and either the cluster or a chart install can still be on the old one. First, print the cluster's stored versions:

```bash
kubectl get crd sandboxes.agents.x-k8s.io -o jsonpath='{.status.storedVersions}'
```

Repeat the command for `sandboxclaims.extensions.agents.x-k8s.io`, `sandboxtemplates.extensions.agents.x-k8s.io`, and `sandboxwarmpools.extensions.agents.x-k8s.io`.

Second, inspect each environment's install of the sandbox chart, substituting that environment's own Helm release and namespace:

```bash
helm get manifest cma --namespace cma
```

Read the API version of the `SandboxTemplate` object in the output. If either check shows `v1alpha1`, the sandboxes must migrate, and the path depends on the GKE version.